`FileUploadParams.builder().file(...)` accepts a `java.nio.file.Path` as is in the Anthropic Java SDK. Once built, the params go to the beta method `client.beta().files().upload(...)`, which returns a file object. The `id()` of that object is the value a Managed Agents session resource uses to refer to the uploaded file.

```java
var dataCsv = Path.of("data.csv");

var file = client.beta().files().upload(FileUploadParams.builder()
    .file(dataCsv)
    .build());
System.out.println("File ID: " + file.id());
```